**Q: If I've understood this correctly, when the Pixeltable plugin helps me hook up something like OpenAI, the provider ends up as a column in my table. Is that how it works?**

Yes. The Pixeltable plugin in the Claude marketplace has a slash command for this:

```
/add-provider
```

The command walks you through wiring up any supported AI provider as a computed column in your Pixeltable tables. OpenAI and Anthropic are the two examples given for it, and the plugin covers integrations with 25+ providers, including Gemini, Groq, Bedrock, Together, Fireworks, and Ollama. The command applies to supported providers. According to the plugin's listing, inserting a row in Pixeltable automatically triggers the entire computed-column pipeline.